A marina operator's developer keeps one task outside Amazon's cloud: an external timer that wakes a berth-availability agent every morning. Everything else, including the agent itself, goes through Claude Platform on AWS, and the timer service is one more account to maintain.

Scheduled deployments, a feature of Claude Managed Agents, is the one to look at for running an agent on a schedule. On October 14, 2026, scheduled deployments became available on Claude Platform on AWS. A design drawn up before that date may have assumed that the feature was missing there.

The developer can now plan the morning run as a scheduled deployment. The announcement named Claude Platform on AWS, which is a separate offering from Claude in Amazon Bedrock, so the developer should confirm which of the two the account uses.